**Q: My notes say `precomputeCompactionEnabled` is off by default in Claude Code, so I have to opt in. Still right?**

Your notes describe an older range of versions. The default was `false` from Claude Code v2.1.219 until v2.1.283. Now the key is unset by default, which leaves precompute compaction on for Pro, Max, Ultra, and Team plans in the sessions where it's available.

Precompute compaction writes a conversation summary in the background before the context fills up, and each such summary counts toward usage. `precomputeCompactionEnabled` is a Boolean, and you can place it in any settings file: user, project, local, or managed. A value of `true` lets Claude Code write the summary in the background where the feature is available. With `false`, the summary is written when the conversation compacts, and idle compaction also turns off in the VS Code chat panel and desktop app.